Staged changes are how the merchant agent in the open-source Claude for commerce blueprint proposes any write, be it a listing update, price change, inventory action, promotion, or campaign. Each one gets a server-generated ID and appears to the operator as a preview card. Guardrails, such as maximum price move, promotion depth, restock size, campaign budget, and protected fields, are checked twice: once when the change is staged and again when it is applied.